To see a working chat UI over a multi-agent M&A research team on a local machine, install the dependencies and launch the dev server, then visit port 3000 at http://localhost:3000:

```bash
bun install && bun dev
```

These are the run instructions for the `solution/` app of Deal Desk, Anthropic's unmaintained workshop sample built on the Claude Managed Agents API and published in the anthropics/cwc-workshops GitHub repository.